Dozens of volunteers have contributed functions to an open-source community garden manager, and no two followed the same naming style. The descriptions, though, are clear sentences such as "Record which plot was watered today." The maintainer wants Claude to look things up in ordinary words.

The BM25 variant of the tool search tool on Claude Platform fits that wish: Claude searches the tool catalog with natural language queries, each up to 500 characters. The other variant, `tool_search_tool_regex_20251119`, has Claude build regex patterns. Both are available on Claude 4.5 and later models, so the project's `claude-sonnet-5-6` setup qualifies.

```json
{
  "type": "tool_search_tool_bm25_20251119",
  "name": "tool_search_tool_bm25"
}
```

This entry goes in the request's `tools` array without a deferral flag. The garden functions go in the same array, with `defer_loading: true` on the ones that should stay out of context until Claude finds them.